Backing up everything as JSON, restoring from that backup, or clearing all data to reset the app are the three data management options planned for Canopy, a JIRA-like project management application. Next to them, a user picks a Light, Dark or System theme, a default project, a collapsed or open sidebar, panel or modal display for issue detail, and a date format. Notifications are deferred as a future item. All of this makes up the user profile settings in `prompts/canopy/BUILD_PLAN.md` from Anthropic's archived anthropics/riv2025-long-horizon-coding-agent-demo repository.